**With older models I fed requirements in small pieces so they wouldn't get lost. Still the right approach for a mostly hands-off coding agent on Claude Opus 4.8?**

No, front-load them. When a coding agent has few user interactions, the first human turn should specify the task, the intent, and the relevant constraints. A well-specified, clear, and accurate description upfront can help maximize autonomy and intelligence while minimizing extra token usage after user turns. This pattern suits Claude Opus 4.8 because it is more autonomous than prior models.

The piecemeal approach carries a cost when the pieces are vague. Ambiguous or underspecified prompts delivered progressively over multiple user turns tend to reduce token efficiency relative to a complete brief, and they sometimes reduce performance as well.